# How to register an Entra app for the Claude Office add-in in Outlook

These steps, from the claude-for-msft-365-install plugin in anthropics/financial-services, apply when the manifest of the Claude Office add-in sets `graph_client_id`, so that Outlook's Microsoft Graph permissions are consented against your own app.

1. **Create the registration.** Open the Entra admin center, go to App registrations → New registration, and make the app single-tenant. A single app can serve as both client (the add-in signs in as it) and resource (a backend validates tokens audienced to it). Use two apps if your policy requires the split.

2. **Add the redirect URIs.** Under Authentication → Add a platform, choose Single-page application (SPA). Do not choose Web or Mobile/desktop. Add both of these:

```
brk-multihub://pivot.claude.ai
https://pivot.claude.ai/msal-redirect.html
```

The first URI serves the broker for nested app authentication (NAA), which desktop Office and Outlook web use. If it is missing, sign-in fails with `AADSTS50011`. The second is the SPA fallback for Excel, Word and PowerPoint on Office for the web, because those apps don't inject the NAA bridge.

3. **Request the Graph permissions.** Under API permissions → Microsoft Graph → Delegated, add five permissions: `Mail.ReadWrite`, `Calendars.Read`, `People.Read`, `User.Read` and `offline_access`.

4. **Grant admin consent.** Still under API permissions, select Grant admin consent for your tenant. This step closes the registration in every use case of the add-in, Outlook included. If you skip it, each user meets a consent prompt, and where user consent is disabled the users are blocked.